Prices change, and a social content calendar lasts a long time, so a figure remembered from a previous session may no longer be right. When Shopify returns no price for a product, the correct response is to report the gap and ask the business owner rather than reuse the old number. Claude is given that instruction by social-content-engine, one of the skills in Anthropic's small-business plugin.